Planning an authorized read of a document through the Google Docs API, or debugging one, can involve tab traversal, suggestions view and export boundaries. Automations.app covers these topics with a skill in its Claude marketplace plugin, Google Docs Skills - Automations.app. The description of the skill concerns reads that are authorized, and the skill's name is google-docs-api-read-planning.